**`self.messages.extend(self._due_system_messages())` comes second**

This line adds the mode notices for a turn in Anthropic's Python orchestration mode example for the Claude API (model `claude-opus-5-6`), where a session switch makes parallel subagents the default. It runs directly after the user's input is stored:

```python
self.messages.append({"role": "user", "content": user_input})
self.messages.extend(self._due_system_messages())
```

The added entries are `{"role": "system", "content": ...}` messages: an exit notice, the full mode text on entry, or a periodic refresher. In that position they follow a user turn, as the placement rule demands, and no cached byte ahead of them changes. Only supported models and platforms accept mid-conversation system messages.